A platform engineer has collected permission rules, hooks and plugins over the months. While Claude follows up on his pull request in Claude Code, a line appears that begins `In this session there's a way around` and continues with `the watch's limits`.

A watch is the continuing work that `/ship` or `/steward` does on a pull request, and it has limits. This message, which can also continue with `these limits` or `my limits`, warns that a setting in his session lets some commands get past them. The setting might be a rule, a hook, a plugin or the sandbox, and the text following the message identifies it.

He can list his rules by typing `/permissions` in a terminal session, or by reading his settings files. If he'd like the watch ended while he decides what to do, this command ends it:

```
/steward stop
```